Giving Claude tools to call means defining each one according to a schema, picking among the `tool_choice` options and writing code to handle the results. Together these make up tool use on the Claude API. For tool calls that are asynchronous, Claude Platform offers async tools, with dedicated guidance on the async tool loop, handling output safely, managing calls, errors and use with other features.